**Which requests check web tool settings?**

Four requests trigger validation of `web_search` and `web_fetch` settings in Claude Managed Agents (beta header `managed-agents-2026-04-01`): creating an agent, updating an agent, creating a session that supplies `tools`, and updating a session that supplies `tools`. A badly formatted domain is reported by its list name and zero-based position, for example `allowed_domains.0: IP addresses are not supported; provide a plain hostname like "example.com"`. Format violations and limit violations alike come back with status 400 and the error type `invalid_request_error`.